**Why a method is missing from the Claude Cookbook RAG chart**

A retrieval augmented generation (RAG) method can vanish from the comparison chart in the Claude Cookbook's RAG guide of July 2, 2024 when its results JSON is incomplete. Each file must hold all of `average_precision`, `average_recall`, `average_f1`, `average_mrr` and `end_to_end_accuracy`; an incomplete result is skipped and a warning naming it is printed. If every result fails, no plot appears and the output reads "No valid results remaining after validation." The Python function that enforces this is `plot_performance`, and its test is a single line:

```python
if not all(metric in result for metric in required_metrics):
```

Here `required_metrics` is the list of those five key names.